`git.private_hostnames` is a file-only setting of a self-hosted Claude Managed Agents server, with no default and no environment variable. It lists the hostnames from `git.allowed_hostnames`, the allowlist of Git hosts, that resolve to a private address. Entries are written without a port. For every hostname that isn't in this list, the server connects only to the public addresses of that host.